A market analyst's overnight script sends competitor pages to Claude for summaries. One morning a summary describes an error page, because the download failed and the script passed along whatever came back.

The Claude Cookbook recipe for summarizing web pages with Claude Haiku (`claude-haiku-5-5`) guards against this. The application fetches the page itself with the Python `requests` library and checks the HTTP status code before anything goes to the Claude API:

```python
import requests

response = requests.get(url, headers=headers, timeout=30)
if response.status_code == 200:
    page_content = response.text
else:
    print(f"Failed to fetch the web page. Status code: {response.status_code}")
    exit(1)
```

`url` is the page address, and `headers` carries an identifying `User-Agent`. Only a 200 status leads to `page_content` being filled from `response.text`. Any other status is printed and the script stops with `exit(1)`, so the analyst sees the code and no prompt is built from a failed download.